**`CLAUDE_CODE_ADDITIONAL_DIRECTORIES_CLAUDE_MD`**

`CLAUDE_CODE_ADDITIONAL_DIRECTORIES_CLAUDE_MD`, set to `1`, makes Claude Code load memory files from directories specified with the `--add-dir` flag. The files it loads are `CLAUDE.md`, `.claude/CLAUDE.md`, `.claude/rules/*.md`, and `CLAUDE.local.md`. Without the variable, additional directories do not load memory files.

```bash
export CLAUDE_CODE_ADDITIONAL_DIRECTORIES_CLAUDE_MD="1"
claude --add-dir ../shared-lib
```